**Working on a copy or on the original background conversation**

After Claude Code refuses to open a running background session through `claude --resume`, for instance because the command includes `--model`, decide which conversation you want. To continue the original with your flags in effect, agent view must be on; stop the session and then run the same command again:

```bash
claude stop <id>
```

To work in a copy of the conversation instead, repeat the `claude --resume` command with `--fork-session` added.